`docker compose up`, including the `docker compose up -d` form that reruns a migration during risk detection troubleshooting, has preconditions on a self-hosted Claude Managed Agents server. First, run it only where none of these are set in the terminal: `ANTHROPIC_` variables, `CMA_` variables, `SSL_CERT_` variables, and proxy variables. Second, give it the `COMPOSE_FILE` value or `-f` options that were used when the stack was started.